`Invalid access token` (`-32001`) is a Zoom MCP server error with three possible causes listed in the troubleshooting guide of the partner-built Zoom plugin for Claude: the access token expired, it was revoked, or it does not contain the exact MCP scopes (the permissions attached to the token) that the called tool needs. The guide's fix has four steps: refresh the token, update the `ZOOM_MCP_ACCESS_TOKEN` environment variable, restart Claude Code, and verify the MCP-specific granular scopes.